**p50 and p90 in latency measurement**

p50 and p90 are the two percentiles that the Claude Cookbook's latency optimization notebook tracks when timing an agent built on the Claude API. The p50, or median, is the time that half of all tasks finish within. The p90 is the time that 90% of tasks finish within. Reporting the pair shows what latency looks like for the typical user experience and for the slow one.